**Q: Two chores landed on my desk: get Claude Code ready for use with Claude in Amazon Bedrock, and move our repo to a newer Opus model. Any shortcuts?**

There's one for each. With Claude in Amazon Bedrock (the `bedrock-mantle` endpoint), use the latest version of Claude Code. Upgrading takes a single command:

```bash
claude update
```

The model move is something Claude Code can do for you. Give it this prompt to migrate your project's code:

```text
/claude-api migrate this project to the latest Claude Opus model
```

Amazon Bedrock sets access criteria per model, so if the target is Claude Opus 5.5 or Claude Opus 5, check them under Amazon Bedrock model access in the AWS console.